Kwame wants his desktop status bar to show how many of his unattended Claude Code tasks are waiting on him. He found a JSON file for each task in his home directory and started writing a parser for it.

The file he found is `~/.claude/jobs/<id>/state.json`. It holds the per-session state that agent view, Claude Code's research preview screen for background sessions, displays. It is meant to be read through `claude agents --json` instead of being parsed, because the files under `~/.claude/jobs/<id>/` are not a stable interface.

His status bar should poll this command:

```bash
claude agents --json --all
```

It prints a JSON array and exits, and `--all` keeps listing sessions whose process has exited. Each background entry has a `state` of `working`, `blocked`, `done`, `failed`, or `stopped`, so Kwame counts the `blocked` ones to see which sessions need him.